Profiling the latency of a Claude API application sometimes calls for measurements that nothing in the project records yet. There are two accepted places for the new instrumentation. One is the program that runs the project's quality evaluation, known as the eval's runner. The other applies to an application that lacks any logging, where the added timing code sits behind a flag.